On neither Claude Platform on AWS nor Microsoft Foundry (hosted on Azure) is a Mythos model listed for compacting old turns while preserving a verbatim tail. Elsewhere the answer depends on version. Claude Mythos 5.1 is listed on Amazon Bedrock, bedrock-runtime, Google Cloud (Google managed) and Foundry (hosted on Anthropic). Claude Mythos 5.2 has three of those four, lacking plain Amazon Bedrock, and Claude Mythos 5 has three, lacking bedrock-runtime. These listings describe keep-tail compaction, a beta of the Claude Messages API.